Members of a HIPAA-ready Claude Enterprise organization do not yet have access to three of Anthropic's beta features. Those three are Claude Docs, Claude Slides and Claude Design, each listed as not available yet for organizations of that kind. They also fall outside the Business Associate Agreement (BAA) that a Primary Owner accepts when activating HIPAA compliance, since the BAA excludes these features that are currently in beta.